A biology lab's lone programmer, Grace, has a routine she dislikes. She asks Claude for a script, copies it into her terminal, runs it on measurement files, pastes the output back and repeats. She wants Claude to do the running, while she decides which files go in and which results come out.

Combining the Files API with the code execution tool of the Anthropic API gives her that split. She delegates the complex computational task to Claude, which executes Python in an isolated Docker container and iterates on the solution. She keeps control over inputs and outputs through the Files API: she uploads the files that she chooses, passes their IDs in container upload blocks, and downloads what Claude generates. The container has no network access, so the Files API is the primary route in and out.